Claude in Chrome, the browser extension through which Claude acts on websites, is controlled by two settings. The first is an organization-level toggle, labeled **Enable for your team**, which turns the extension on or off for an entire Team or Enterprise organization. The second is a per-role capability that admins can grant or withhold. That second setting applies to Enterprise organizations that use custom roles.